**Q: Is there a quick pre-launch checklist for a Linked billing app's Console page?**

Five checks cover the setup of a Linked billing app (beta on Claude Platform). Open the app's page in the Claude Console and confirm each one:

1. No warning says that the app can't authenticate.
2. The **Client authentication** tab lists your identity provider along with its **Expected audience**.
3. That tab also lists the operator service account and the app's default workspace.
4. On the **Permissions** tab, `billing:attribution` is turned on under **Billing**.
5. **Offline access** is turned on there too, if you chose to get refresh tokens.

After your last saved change, let a few minutes pass before linking a customer, so that the change can reach `auth.claude.com`.